An engineer uses Claude Ultra for side projects and has been asked to set up the Claude Team plan for his employer. He wants both afterwards, and his plan is to let the personal subscription get cancelled and then buy it again.

The team-creation flow has an opt-out box that makes this unnecessary. It is labeled "Keep your personal account separate". Checking it during the upgrade keeps a personal Pro, Max, or Ultra subscription active.

Without it, an in-place upgrade to Team cancels an individual subscription bought directly from Anthropic automatically, with a prorated refund for the unused portion of the billing period. For Google Play purchases, Anthropic asks Google Play to cancel. Because the box appears in the team-creation flow, he should look for it while he upgrades.